**Why a connected tool is missing on web or mobile**

If a tool works with Claude in Claude Desktop and Claude Code but does not appear in the browser or on a phone, the connection type can explain it. Connections that run locally on the computer are offered only in those two products and never on web or mobile. This local type is the desktop extension, as opposed to the remote connector, which works on every surface.